**Worked example: criteria for Okonkwo Mechanical**

The speed-to-lead skill in Anthropic's Small Business plugin sorts a business's inbound inquiries against stored qualification criteria. Its template opens with a Built line (date, number of closed-won deals, number of customers) and an Updated line (what changed), followed by four sections. The skill illustrates the format with this sample:

```
## Qualification criteria — Okonkwo Mechanical
Built:   2026-07-27  ·  From: 40 closed-won deals, 340 customers
Updated: 2026-07-27 — initial

Takes on:
  Services:  Commercial HVAC install, service contracts, emergency repair
  Customer:  Property managers and commercial buildings, 3+ locations preferred
  Geography: 30 miles of Salem
  Deal size: Above ~USD 2,000; smaller only for existing customers

Does not take on:
  Residential new construction
  Refrigeration (commercial kitchen) — no certification
  Anything past Eugene

Hot signals, beyond the defaults:
  System down or no heat/cooling — always hot regardless of fit
  Any mention of a multi-building portfolio

Refer out to:
  Refrigeration → Basin Cooling, ask for Teri
  Residential new build → Halvorsen Heating
```

A commercial kitchen refrigeration request with no urgency is Out of scope here. Claude still answers, says plainly that it isn't a fit, and names Basin Cooling. The skill argues that such replies bring referrals back, whereas silence invites a public review complaining that nobody replied. It credits the "does not take on" and "refer out" sections with most of the work, since they turn a dead end into a thirty-second answer that builds reputation.

The owner's own hot signals add to five defaults: explicit timing, a named budget or approved project, questions about availability or start dates, a repeat customer or named referral, and a deal well above the owner's average size. A marginal-fit message reporting a failed unit goes to a human now, because urgency beats fit for routing.